Whether existing tests can judge a port depends on what they touch. Tests that import source-language internals cannot, so a portable parity harness, built with `prompts/00b-judge-setup.md`, is run on the old and the new code and the two results are diffed. Tests that exercise the public surface, meaning the CLI, API or exported interface, can be pointed at the new code directly, with each failure rerun on the old code and sorted as regression, inherited or environment. The Claude Code Migration Kit does this in Step 6, "Match behavior."